**My coding agent makes dozens of Claude calls per ticket. Is there a setting that covers tokens for the entire loop?**

Look at task budgets. In the Claude Messages API, `output_config.task_budget` sets a token budget across a full agentic loop, meaning the whole series of steps your agent takes on a ticket. That is the scope you describe: one allowance for the run as a whole.

Pay attention to the word "advisory." The task budget is guidance for the loop, so don't build on it as a guaranteed ceiling. It is also a different setting from `max_tokens`, the limit you set on a request, which can end a response with `stop_reason` equal to `max_tokens`.